**When an invite is rejected because of the email's domain**

Two separate domain checks can block an invitation through the Claude API's Create Invite endpoint (`POST /v1/organizations/invites`), each with status 400. If the organization limits invitations to an allowed list of domains, an address outside that list is refused, and an empty list refuses the address as well. That failure is `email_domain_not_allowed`. If the domain is missing from the domains verified for the organization's parent organization, the failure is `cannot_invite_emails_with_unverified_domains`. Both codes are read from `error.details.error_code`.